Comparing phone plans means one tab per carrier, and a consumer-advice site's agent opens and closes plenty. Its executor adds a friendly line such as "tab opened" and a thumbnail to those results.

That content doesn't fit the browser use tool (`browser_toolset_20260801`). Four tab-management members have a strict format: `new_tab`, `switch_tab`, `close_tab` and `list_tabs`. A successful result for any of them consists of exactly one `browser_state` block, the block that reports tab information such as titles and URLs. Neither text nor an image goes beside it.

Every other member is looser. Its result holds text or an image and may add a `browser_state` block. When a `key` call presses Enter and a results page loads, for instance, the result pairs its short acknowledgment with a block giving the tab's updated URL. Tab titles and URLs come from pages, so they are untrusted input.